A developer of a build-assistant sidebar refreshed his list of running jobs whenever the list changed. To keep a finishing job's row in place until its final status and completion notice were in hand, he had added a short timer before each refresh.

Version 0.3.292 of the TypeScript Claude Agent SDK changed the event order in a way that makes the timer unnecessary. For a background task that is finishing, `background_tasks_changed`, the event carrying the background task entries, was changed to arrive after that task's `task_updated` and `task_notification`.

On that version his handler can record the outcome from `task_updated` and `task_notification` first, then refresh the list when `background_tasks_changed` comes, knowing both of the finishing task's other events were already delivered. The change described finishing background tasks specifically.